An engineer joining a Claude Enterprise organization can land in the Engineering group on acceptance, with no follow-up call, if the Admin API invite already names that group. The assignment happens when the invite is accepted, not when it is sent. The group's `rbac_group_`-prefixed ID goes in the optional `rbac_group_ids` list, and a non-empty list calls for the `write:rbac_groups` scope alongside `write:members`. This Python SDK call shows it:

```python
client = anthropic.Anthropic()

invite = client.organization.invites.create(
    email="newhire@example.com",
    role="managed",
    rbac_group_ids=["rbac_group_01UvWxYzAbCdEfGhIjKlMn"],
)
print(f"status: {invite.status}")
```